**Which process the runner shutdown timings cover**

Shutdown figures for Claude Code self-hosted runners, such as the `This runner needs up to 80s` startup line, describe the runner processes that execute cloud sessions in your network. Don't copy them onto the orchestrator. That process follows separate timings and needs a separately chosen stop timeout (the supervisor's wait between `SIGTERM` and a kill). For `claude self-hosted-runner orchestrator`, the flag to size alongside that timeout is `--shutdown-drain-sec`. Both processes belong to self-hosted environments, which Team and Enterprise plans can use in public beta.